**Q: Which fields feed the payroll numbers in the month-end-prep close packet, and how are the rows laid out?**

A: The Payroll sheet in the close packet from Anthropic's small-business plugin exists only when a payroll connector is connected. It sets payroll totals beside what the ledger recorded, with one row per payroll run, a contractor row and a total row. The Run column holds the check date, or "Contractors" for the contractor-payments row. The amounts come from these connector fields:

- Gross pay: `totals.gross_pay`
- Employer taxes: `totals.employer_taxes`
- Employee taxes: `totals.employee_taxes`
- Net pay: `totals.net_pay`

The contractor row is the exception in the Net pay column, where it uses `total.wages`, spelled with the singular `total`.